A browser task that runs into a login screen can still be completed by Claude without Claude ever viewing the password or one-time code. This works when the login is saved in 1Password and 1Password itself fills it in on the page. The feature that provides this is called 1Password for Claude, a beta for paid plans that runs with Claude Desktop on macOS and needs Claude in Chrome.